Automatic approval of a tool in the Claude Agent SDK comes from naming it in `allowed_tools`. This matters for dynamic workflows (scripted orchestration of many subagents, supported in Python from `claude-agent-sdk` 0.2.90), because Claude starts one by making a tool call. The tool it calls is named `Workflow`, and adding that name to the list lets the launch go through. Subagents spawned by the workflow inherit the same allowlist and run in `acceptEdits` mode.